# Run log: a Claude Tag provisioning script executed twice

An administrator ran the same setup script two times against the Claude Tag API, the beta API through which Claude Enterprise organizations manage Claude Tag in Slack. Each step is listed with the result of its second run.

**Step 1: create a Claude Tag Bundle.** The organization ended up with two Bundles. The API takes no `Idempotency-Key` on any endpoint, and a repeated create request produces another Bundle. This is the single change that can't safely be repeated. When a create request times out or fails with `5xx`, the script should wait briefly and list the Bundles before trying again.

**Step 2: add a credential and a domain entry to a Bundle that already held both.** Neither was duplicated. Both calls returned `409`, one with `credential_already_exists` and the other with `domain_already_exists`.

**Step 3: set a value that was already set.** Nothing was written, because a request that alters nothing causes no write.

**Step 4: send a credential's secret again.** The credential's `updated_at` moved. This is the exception to step 3: any request carrying a credential's secret moves that timestamp. The field is `updatedAt` in Java and PHP and `UpdatedAt` in C# and Go.

**Step 5: delete an old domain entry.** The second `DELETE` returned `404`, since the first run had already removed the entry. A `404` on a credential's ID has one more possible cause: the ID also returns `404` once a person replaces that credential's secret in claude.ai.

The only step that needed cleanup was step 1, and deleting a Bundle is a task done in claude.ai.